`/clean_gone` is a slash command in Anthropic's Commit Commands Plugin for Claude Code that cleans up local branches already deleted from the remote repository. It lists all local branches to identify those with [gone] status, removes any worktrees associated with them, and then deletes the branches. Afterward it reports what was removed, or says that no cleanup was needed. Both regular branches and worktree branches are handled. The command is typed as:

```bash
/clean_gone
```